# The Masnet plugin for Claude: purpose and parts

Masnet is a plugin in the Claude marketplace that brings Chile's public procurement into Claude. Its listing, written in Spanish, opens with "Compras públicas de Chile desde Claude" and names three kinds of research work. Users can search and evaluate the tenders (licitaciones) of Mercado Público. They can cite the tender documents, known as bases, and put questions to KIM, Masnet's document assistant. They can also check market prices and purchase orders.

The package has two kinds of component. One is the Masnet MCP connector, which connects to mcp.masnet.com. The other is a set of seven skills, which the listing describes as teaching each workflow:

- masnet-acciones-y-propuestas
- masnet-bases-y-kim
- masnet-configuracion
- masnet-licitaciones
- masnet-mercado-y-precios
- masnet-ordenes-de-compra
- masnet-primeros-pasos

One of the seven has a place at the beginning of the work. The masnet-primeros-pasos skill contains the common rules for working with Masnet from the assistant, along with the first steps of the connection. Its description says to use it before the first query to Masnet in a conversation.

Beyond research, the plugin can act in Masnet, provided the user authorizes it. With that authorization it can leave notes, reminders and marks, and these can be undone for 24 hours. It can also prepare emails, decisions, bid lines and quotes. For this second group the plugin does the preparation and the user confirms the result in Masnet.